**Q: Do I have to persist pending tool calls in my own database so a redeployed Managed Agents client knows where it left off? TypeScript, custom tools.**

Anthropic's TypeScript reference custom tool loop for Claude Managed Agents (`client.beta.sessions`) takes a different approach: it keeps the state of each call from the session's own events. A session is one run of an agent, and its history holds events such as `agent.custom_tool_use` and `user.tool_confirmation`. The loop reads that history on startup, so it can resume after a process restart, and it can reconnect when the stream drops. One consequence matters for redeploys: a tool that was still running when the old process died is run again, so your tools must be safe to repeat. The loop needs `@anthropic-ai/sdk` 1.19.0 or later.